**Q: What do Slack's AI recaps actually show?**

AI-Generated Recaps, a Slack feature enhanced by Anthropic's Claude models, gives a concise overview of priority discussions across channels. To build that overview it prioritizes important messages and unread mentions. Anthropic's customer case study on Slack describes the capability as a way to streamline work. Recaps are listed separately from Slack's Instant Summaries feature, which summarizes channels and threads with key decisions and action items highlighted. The recap's emphasis is on which discussions take priority across channels.